An embedded-systems developer asked Claude, through claude.ai/code in the browser, to run her build, and it could not find the toolchain and settings she had installed on her workstation over the years. None of them are committed to the repository.

She had started a Claude Code cloud session, and cloud sessions use only the repository, not local configuration. For work that depends on local config, tools, or environment, two other options fit better. One is running Claude Code locally, from her terminal, her IDE, or the Desktop app with **Local** selected. The other is a local session with Remote Control, which also lets her chat from claude.ai or the mobile app and keeps running while the session stays open on her machine. Both run code on her machine, with her local config and her machine's network.